Where does a task budget go in a Java request to Claude? It lives inside the output config, and only the beta endpoint, `client.beta().messages()`, is used for it. Reading from the outside in, the request's `.outputConfig(...)` call receives a `BetaOutputConfig`, that object's builder exposes `taskBudget(...)`, and the innermost value is a `BetaTokenTaskBudget`. In the Anthropic Java SDK the nesting has this shape, with the remaining builder calls elided:

```java
.outputConfig(
    BetaOutputConfig.builder()
        .taskBudget(BetaTokenTaskBudget.builder()...))
```